**IP allowlisting and lockout risk**

IP allowlisting (beta) denies access from addresses outside a Claude organization's listed ranges, and that includes organization admins and Claude Enterprise owners. They can therefore shut themselves out. To avoid this, the organization can optionally give admins (or owners, in Claude Enterprise) a way back in. It is narrow by design of its scope: from a disallowed address, they reach the allowlist settings and nothing else.